**The `response.ok` check in the Zoom plugin's list and delete examples**

`response.ok` is the test that the partner-built Zoom plugin's meeting-lifecycle examples use to catch a failed Zoom API call. In the Node.js functions `listAllMeetings` and `deleteMeeting`, a false value leads to parsing the JSON error body and throwing an `Error` whose text includes `error.message`. The delete function's version reads:

```javascript
if (!response.ok) {
  const error = await response.json();
  throw new Error(`Failed to delete meeting: ${error.message}`);
}
```